Late on a Friday, Jonah, a site reliability engineer, is asked to retire one automated agent job. He has a terminal, an API key and the job's ID, and he would prefer a single command to writing a program.

When the job is a deployment in Claude Managed Agents (beta), meaning a configured instance of an agent, he can archive it on the Claude API with curl. The request is a POST with no body, and the example sends `Content-Length: 0`:

```bash
curl https://api.anthropic.com/v1/deployments/$DEPLOYMENT_ID/archive \
    -X POST \
    -H 'Content-Length: 0' \
    -H 'anthropic-version: 2026-10-21' \
    -H 'anthropic-beta: managed-agents-2026-04-01' \
    -H "Authorization: Bearer $ANTHROPIC_API_KEY"
```

Jonah sets `DEPLOYMENT_ID` to the deployment's identifier and `ANTHROPIC_API_KEY` to his key, which travels as a bearer token in the `Authorization` header. A successful call returns status 200 with a `BetaManagedAgentsDeployment` object.